**The moving `cache_control` marker**

In a multi-turn conversation on the Claude API, `cache_control` is the prompt-cache breakpoint placed on the last content block of the newest turn, so it shifts forward with every request.

```json
messages[-1].content[-1].cache_control = {"type": "ephemeral"}
```

Two neighboring payloads therefore never agree on where the marker sits. That movement does not invalidate anything: blocks marked by an earlier request are still cache hits. Delete the markers from both bodies before running a diff, so that the first remaining difference in the overlap is a real one.